Tomás maintains the backend of a ticketing site. It has public web routes, an AI agent that calls tools, and overnight jobs that work through a queue. He would like one starting point for securing all three kinds of code.

In the Arcjet plugin for Claude, that starting point is the `arcjet` skill. The marketplace listing says it adds Arcjet security protection to HTTP routes, AI agent tool calls, MCP (Model Context Protocol) servers, background jobs and queue workers, so each part of his system falls within its scope. The protections it covers include rate limiting, which caps how often requests are accepted, along with bot detection, email validation and prompt injection. Tomás adds the plugin through the listing's "Add to Claude" link and uses `arcjet`, which is also the skill that the listing names in place of its three deprecated skills.